**Send to options in the Claude Doc Share menu**

Send to options for partner apps were added to Claude Desktop in v4.4212.0, released on 2026-10-29. They appear in the Share menu, and the release named Canva as one example of a partner app. The options are tied to a condition: they show when a Claude Doc is open on its own page.